**Q: If a routing has no revision on it, the claude-for-manufacturing consolidated dataset just treats it as the current one, doesn't it?**

It does not. On the `routings` tab, `part_revision` is the revision the routing was written for, and a null there does not mean "current". Such a routing is reported as revision-unknown and is never assumed to match the drawing. A separate column, `routing_mismatch`, records known problems. It reads `no_matching_part` when the routing's part is absent from the item master, which is mismatch class 1. It reads `revision_mismatch` when the routing is for a revision other than the one being quoted or held as current, which is class 4 and has no automatic fix. When neither applies, the column is null.